**How to add the advisor tool to a Messages API request**

The advisor tool on the Claude Platform lets an executor model (Sonnet or Haiku, which runs the task) consult an advisor model (Opus, which gives guidance). Anthropic's steps for the beta, published on April 9, 2026, are as follows.

1. Add the beta feature header `anthropic-beta: advisor-tool-2026-03-01`.
2. Add the `advisor_20260301` tool to the Messages API request. The request's own `model` is the executor, and the advisor model is named inside the tool entry.
3. Modify the system prompt to suit the use case.

Anthropic's example for step 2 uses Sonnet 4.6 as executor and Opus 4.6 as advisor:

```python
response = client.messages.create(
    model="claude-sonnet-4-6",  # executor
    tools=[
        {
            "type": "advisor_20260301",
            "name": "advisor",
            "model": "claude-opus-4-6",
            "max_uses": 3,
        },
        # ... your other tools
    ],
    messages=[...]
)
```

The `max_uses` parameter is a built-in cost control that caps advisor calls per request, here at three. A second control is in the response: advisor tokens are reported separately in the usage block, which lets a developer track spend per tier.

Existing tools go in the same `tools` array, where the comment in the example marks their place. Because the advisor is just another entry in the request, one agent loop can search the web, execute code and consult Opus.

For testing, Anthropic recommends running an existing eval suite against three configurations: Sonnet solo, Sonnet as executor with Opus as advisor, and Opus solo.